"A guide to the anatomy of effective commerce agents," written by Ali Shazal and Matthew Koen and published by Anthropic on September 2, 2026, recommends writing a commerce agent's long-term memory asynchronously. Long-term memory here means the facts that should survive across sessions. At the end of each turn, or every few turns in a long session, an agent in a separate thread or process reads the conversation and creates, updates, or deletes facts in the store. That background agent keeps its own working context as the session goes on.